Self-hosted sandboxes give Claude Managed Agents a place to run tool execution other than Anthropic's infrastructure. Anthropic made them available on May 19, 2026, as an alternative to the arrangement in which an agent's tools execute on Anthropic's side. A second date matters for AWS customers: on May 29, 2026, ten days after the first release, self-hosted sandboxes also became available on Claude Platform on AWS, the offering that serves the Claude API through AWS with AWS billing and IAM authentication.